Choosing between a patent chart and a civil chart is left to the user in Anthropic's litigation-legal plugin: with no mode flag given, Claude is instructed to ask rather than pick one. The mode flags are `--patent` and `--civil`. Alongside them, a user may pass one of `--infringement`, `--invalidity` or `--review`, as well as `--claim <n>`, `--count <name>` and `--target <slug>`. Together these make up the arguments of the `/claim-chart` skill:

```
[--patent | --civil] [--infringement | --invalidity | --review] [--claim <n>] [--count <name>] [--target <slug>]
```